**Can I just cut my Claude API bill first and check quality later?**

That order is risky. The Claude Cookbook guide "Cost Optimization on the Claude API," published August 9, 2026, says that optimizing cost on your own workloads requires a robust eval suite to avoid severe quality regressions. An eval suite is a set of test cases with expected outcomes that you run against each configuration. Without one, you cannot tell a real saving from a regression. Get the task working on a capable model, build the eval, measure a baseline pass rate, and then treat that pass rate as the constraint while you minimize cost. Before a production decision, the guide suggests around fifty eval cases and at least five trials per configuration to minimize nondeterministic variance.